**Where does the webhook secret go?**

*`verify(&body, &headers)` has no secret argument. Where does the Rust SDK get the key for Claude Managed Agents webhooks?*

From the environment, when you construct the client with `Client::from_env()`. That constructor reads the secret from the variable `ANTHROPIC_WEBHOOK_SIGNING_KEY`, so set it for the process that receives the deliveries. After that, the beta call below needs only the raw request body and the headers:

```rust
let event = client.beta().webhooks().verify(&body, &headers)?;
```

It checks the signature and the timestamp of the webhook delivery and hands back the parsed event.